SEP-990, the Model Context Protocol (MCP) proposal created on 2025-06-04, has the MCP client obtain its access token from the MCP authorization server by using an ID-JAG. The ID-JAG is the credential that the enterprise identity provider (IdP) gave the client in exchange for its ID Token. The client includes it in a token request, the authorization server validates it, and the server replies with an MCP access token. The proposal is a Final historical record, so the current MCP specification is authoritative.